**The `gave no verdict` denial in Claude Code**

`gave no verdict` is the phrase that marks one kind of auto mode denial in Claude Code. Auto mode is the permission mode in which a classifier checks actions before approving them automatically. The phrase means Claude Code had no usable verdict for the action from server-side classifier review. When Claude Code can determine a category for the failure, the denial names it in parentheses:

```text
The server-side auto mode classifier gave no verdict (timed out), so auto mode cannot determine the safety of <tool>.
```

Here `(timed out)` is the category.